Claude Sonnet 5.6 and Claude Opus 5.6 take one form of computer use, the client-side tool for desktop control: the computer toolset.

```json
{"type": "computer_toolset_20260801"}
```

A request that sends one of the earlier computer use tools, such as `computer_20251124`, to either model gets a 400. The rejection applies on Amazon Bedrock as well, so choosing that platform does not keep an older declaration alive on these two models.